**I reused my text-streaming handler for Claude's thinking titles, and now the status area is an ever-growing pile of sentences. What should the handler do?**

Replace rather than append. With the thinking titles beta on the Claude Messages API (`thinking-display-titles-2026-12-01`, streamed, `thinking.display` set to `"titles"`), each status line comes as a `thinking_delta` event of its own and ends in a newline:

```sse
event: content_block_delta
data: {"type":"content_block_delta","index":0,"delta":{"type":"thinking_delta","thinking":"Outlining the provisioning and replication setup step.\n"}}
```

Display only the most recent title. Some `thinking_delta` events have `"thinking":""`, and the handler should skip those so that the current title stays on screen until a new one arrives.